**Citations example in the Claude with Amazon Bedrock course**

The Claude Academy course on Claude with Amazon Bedrock demonstrates citations in Python by opening `earth.pdf` in binary mode (`"rb"`) and reading its bytes. One user message then carries two parts: a document part with citations enabled and a text part with the question. `add_user_message` and `chat` are functions that the lesson's code calls.

```python
with open("./earth.pdf", "rb") as f:
    file_bytes = f.read()

messages = []

add_user_message(
    messages,
    [
        {
            "document": {
                "format": "pdf",
                "name": "earth",
                "source": {"bytes": file_bytes},
                "citations": {"enabled": True}
            }
        },
        {"text": "How were Earth's atmosphere and oceans formed?"},
    ]
)

response = chat(messages)
```